**For Zoom's webhook URL validation, I just echo back the token Zoom sent me, right?**

Echoing it is only half of the answer. According to the webhook verification reference in the partner-built Zoom plugin (anthropics/knowledge-work-plugins), the JSON response needs two fields:

- `plainToken`: the original value that Zoom sent in `payload.plainToken`.
- `encryptedToken`: an HMAC-SHA256 of that same `payload.plainToken`, keyed with your webhook secret token and encoded as hex.

In Node.js the hash is computed like this:

```javascript
const crypto = require('crypto');

const hashForValidation = crypto
  .createHmac('sha256', WEBHOOK_SECRET_TOKEN)
  .update(payload.plainToken)
  .digest('hex');
```

Despite its name, `encryptedToken` holds a keyed hash: it is the hex digest, returned next to the unchanged plain token.